**Q: Claude sent me a `.tex` manuscript in Claude Science. My friend on Max just starts typing in hers, but mine isn't like that. How do I edit it?**

The behavior depends on the plan. On Pro, Max, Ultra and most Team plans, a `.tex` (LaTeX) file that Claude sends in a chat opens directly in an editor, which is what your friend has. On Enterprise plans, or whenever the file opens with an **Edit** button, there is an extra step: select **Edit**, make your changes, and then select **Done**. On Team and Enterprise plans, the LaTeX editor also needs **Artifacts** turned on, so ask an Owner to check **Organization settings > Artifacts** if it's missing.